**`/mnt/memory` inside a disposable sandbox: writable, unmounted**

`/mnt/memory` holds the memory-store directories of a self-hosted Claude Managed Agents (beta) session, and a per-session container image must let the worker write there. Bind-mounting those directories to the host is unnecessary. `EnvironmentWorker` uploads changes before the sandbox exits, and discarding the sandbox leaves nothing to clean up. An early stop preserves that upload only when the container receives a signal that its entrypoint converts into cancellation; a kill skips it.